`clear_tool_uses_20250919` identifies tool use clearing, one of the two strategies of context editing, the Claude 4 capability that automatically manages context. When the context grows large, this strategy clears old tool results. That helps an agent in a long session, such as a lengthy code review, keep its conversation manageable. Context editing has configurable triggers and retention policies, and its other strategy, `clear_thinking_20251015`, deals with extended thinking blocks rather than tool results.